`compartment_id`, a read-only String in the Anthropic Terraform provider's `anthropic_beta_workspace` data source, identifies the Workspace's encryption compartment. Its use depends on the cloud. For an AWS KMS customer-managed encryption key (CMEK) that isn't bound to a user profile, the value is referenced in the KMS key-policy condition so that the key is scoped to this compartment. On GCP and Azure, Anthropic enforces the compartment binding automatically, and the key configuration need not reference the value.